The MCP Server Evaluation Guide in the mcp-builder skill of Anthropic's anthropics/skills repository lists independence as a core requirement for evaluation questions. A question should not depend on the answer to any other question, and it should not assume that write operations were carried out while another question was being processed. A second core requirement limits questions to non-destructive and idempotent tool use, so a question should neither instruct nor require modifying state in order to arrive at the correct answer.